**If pushing the authorization request to auth.claude.com fails, should I still send the user on to Claude's sign-in page?**

No. In Sign in with Claude (a beta service), a pushed authorization request (PAR) submits your sign-in values to `https://auth.claude.com/v1/oauth/par` and returns the `request_uri` that the browser redirect needs. When that call returns an error, don't redirect the browser. In Python with `httpx`, check the status before reading the body:

```python
response = httpx.post("https://auth.claude.com/v1/oauth/par", json=payload)
response.raise_for_status()  # on an error, do not redirect the browser
request_uri = response.json()["request_uri"]
```

Here `payload` is the dictionary of authorization values you're pushing. Because `raise_for_status()` comes first, an error response stops the code before it reads `request_uri` or builds a redirect.